Resending a Messages API request minus its fallback credit is a permitted recovery in one case: the request came from a `limited` Claude Managed Agents cloud sandbox (beta, header `managed-agents-2026-04-01`) and was turned down with status 400 for redeeming the credit. Developers using Claude Code or the Claude Agent SDK get this resend done for them. Taking the call out of the sandbox also resolves the failure. The error in question is identified by this text inside its message: `cannot be redeemed from a sandbox with restricted network access; retry without it`.